**Choosing a platform for self-hosted Managed Agents: what stays and what shifts**

Self-hosted workers for Claude Managed Agents can be monitored and stopped on three platforms: the Claude API, Claude Platform on AWS, and Claude Models on Google Cloud (Anthropic managed). All three offer it as a beta, and the beta header is `managed-agents-2026-04-01`.

**Who runs the work loop.** A worker has to claim items from the environment's queue and keep them alive. The worker helpers do this job, which is why your code normally has no direct calls to the claim and keep-alive endpoints. Google Cloud carries a specific condition: on Claude Models on Google Cloud (Anthropic managed), the worker is yours to write, and it calls the Environments Work endpoints.

**How you check on workers.** `GET /v1/environments/{environment_id}/work/stats` reports the queue state of an environment. The field to use for liveness is `workers_polling`, the number of workers seen polling during the previous 30 seconds. With an empty queue and no such worker, the response is:

```json
{
  "type": "work_queue_stats",
  "depth": 0,
  "pending": 0,
  "oldest_queued_at": null,
  "workers_polling": 0
}
```

**Which credentials apply.** Monitoring and operations tooling authenticates with the organization API key and runs outside the worker host. On a cloud platform, other credentials replace the organization API key and the environment key, so check worker authentication for the platform you pick.

**What happens to data.** ZDR eligibility does not extend to Managed Agents, except for self-hosted Managed Agents under Legacy ZDR. A session is a stateful resource, and its transcript is kept until you delete it.